**Can I change the 30-minute wait before `/goal` checks on background tasks? Or turn it off?**

Set `CLAUDE_CODE_GOAL_CHECKIN_MINUTES` for either. Claude Code takes your value as the first check-in interval instead of 30 minutes, and the later intervals scale with it. They double up to four times the first interval, so a value of `10` gives waits of 10, 20, then 40 minutes. (Before v2.1.239, only idle check-ins backed off.)

A value of `0` disables check-ins, with one side effect: it also disables the goal's automatic retries. Those are the attempts Claude Code makes on its own, in interactive sessions on v2.1.269 or later, after failures such as an overloaded server or a dropped connection. Check-ins themselves require v2.1.234 or later.